**Shared session keys and preserved thinking**

A shared session key, or a design that multiplexes several users, can cause a `thinking` block from one Claude API conversation to be replayed under another. That replay fails the preserved thinking check on models such as Claude Fable 5.2, Sonnet 5.5+ and Claude Haiku 5.5. Each block's `signature` records the conversation that produced it: the top-level `system` prompt, the set of `tools`, and every message before the block. A different conversation does not match that record, so session handling belongs in any review for hidden edits.